# Practice problems: building agents on Claude Sonnet 5

**1. An agent fills in forms on webpages, and another operates a desktop application. Which tools does Claude Sonnet 5 support for each?**

The browser use tool, `browser_toolset_20260801`, covers tasks inside webpages. For operating the desktop interface, Claude Sonnet 5 supports computer use through the `computer_toolset_20260801` toolset and through the `computer_20251124` tool version.

**2. A colleague asks whether computer use on Claude Sonnet 5 needs one fixed screen size. Does it?**

No. It works across resolutions, with an upper limit of 2576px / 3.75MP.

**3. A single-pass reviewer is told to "report important bugs." What is wrong with that prompt?**

"Important" is a qualitative term. When Claude Sonnet 5 has to find and filter in the same pass, the threshold should be concrete. One suitable rule is to report whatever could cause incorrect behavior, a test failure or a misleading result, and to leave out only nits such as pure style or naming preferences.

**4. How can you recognize that a Claude Sonnet 5 reviewer is filtering too much?**

Its investigation is as deep as before, yet fewer investigations end in a reported finding, with lower-severity bugs affected most. Precision (how many reports are real bugs) typically rises. Measured recall (how many real bugs are reported) can fall, although the model's bug-finding ability has improved.

**5. A user types "fix the login thing" and clarifies it over five more messages. What does this tend to cost?**

An underspecified coding task delivered progressively tends to make Claude Sonnet 5 less token-efficient and sometimes hurts performance. A clear, accurate and well-specified description at the outset can help the model work with more autonomy and intelligence while limiting extra token usage after user turns.